If a housing clinic's client arrives with a subpoena, a law student can draft the response plan and the supervising attorney signs off on it. The legal-clinic plugin's `build-guide` skill (anthropics/claude-for-legal repository) proposes `litigation-legal:subpoena-triage`, a skill from another plugin, for that situation. A second suggestion applies to clinics of every practice area: whenever a matter a student handles involves sharing personal data outside the clinic, `build-guide` points to `privacy-legal:triage`.